Approval from Anthropic and a compatible organization policy are both needed for one setting change tied to Enterprise Frontier Safeguards (in beta). A workspace save in the Claude Console may be rejected with nothing modified, and the error states either that review must be off or that it isn't offered for data held in your own storage, such as a customer-owned Amazon S3 bucket. The setting in question is Anthropic Human Review, which your organization can turn off only when approved and when its policy doesn't mandate it.